`list_time_records` is the Gusto tool from which the payroll-prep skill in Anthropic's Small Business plugin reads hours, called with the period start and end. The skill tells Claude to check the `source` field first. A value of `native` means shifts with clock-in, clock-out and breaks. A value of `third_party` means timesheets, and `get_time_sheet` is called on a timesheet's top-level id for per-day lines. A value of `none` means Gusto has no hours, so the spreadsheet upload path is used.